**Fifty vending machines, fifty pauses**

Every morning a vending operator's dashboard has Claude Opus 5 check stock levels. The current design handles one machine per model turn, and the report for 50 machines drags.

These checks are similar operations, which makes them a good match for programmatic tool calling on Claude Platform. The feature lets Claude write code that calls tools within a code execution container, and it requires tool version `code_execution_20260120` or later. It performs better when similar operations are batched into a single code execution where possible. Inside one execution, the model is not re-sampled between tool calls, which cuts latency.

The developer should present the morning check as one job covering all machines, so that a single script can loop over them. Batching doesn't loosen rate limits: each tool call from code execution still counts individually.